**Archiving session threads: purpose and the workflow exception**

Archiving is an optional step for a Claude Managed Agents (beta) session thread that has completed its work. Its effect is to free the thread's place under the limit of 25 child threads per session, a limit that idle threads count toward until archived. Threads of a workflow run are handled differently. The server archives them itself, so you don't need to, and a client can't archive them while the run is open.